**Reminding Claude of something for a single turn**

To have Claude read an instruction for just one turn of a tool loop, first append the user message holding the `tool_result` blocks, then follow it with the reminder. On a model that accepts mid-conversation system messages, the reminder takes this form:

```json
{"role": "system", "clear_at": "next_user_message", "content": "Run the linter before you report that a task is done."}
```

The Claude API calls this a turn-scoped system message. It is in beta, so send the header `mid-conversation-system-clear-at-2026-08-21` with the request.